**Q: I've written initiation notes for years and every shop orders them a bit differently. How does the initiating-coverage skill lay out its report?**

The initiating-coverage skill in Anthropic's anthropics/financial-services repository assigns page ranges to six parts of the DOCX report built in Task 5 (Report Assembly):

- Page 1: Investment Summary, in INITIATING COVERAGE format
- Pages 2-5: investment thesis and risks
- Pages 6-17: Company 101, the company material taken from the Task 1 research
- Pages 18-30: financial analysis and projections
- Pages 31-40: valuation analysis
- Pages 41-50: appendices

The layout runs to page 50, the top of the skill's specified length of 30-50 pages.